A test run in which nothing executed, or in which the tests were skipped, is treated as a failure by the Code Modernization plugin for Claude Code. The rule is applied in `modernize-verify`, which clears build output first and then runs the entire suite again. Only the runner's result files or a saved log are accepted as evidence for test counts, and numbers that were simply typed in are disregarded. File times are used to show the legacy code was not changed, a check that executes nothing within the analyzed tree.